**Q: Buy or build: what do most organizations do for AI agents?**

Both, most often. Anthropic's 2026 State of AI Agents Report found that 47% of organizations took a hybrid approach, buying off-the-shelf solutions and also building internally with APIs or developer toolkits. Another 21% relied on pre-built, off-the-shelf agents, and 20% built their own using APIs, open-source models or developer toolkits that require coding expertise. The hybrid approach grew with company size: 33% of startups and small and mid-sized businesses (SMBs), 47% of mid-market companies and 54% of enterprises. Building their own was most common at startups and SMBs, at 25%, versus 20% of mid-market companies and 18% of enterprises.